After hosting a product webinar, Amara finds the transcript in Downloads, the slides on her desktop, and the attendee questions somewhere else. She expects to paste it all into a chat and then copy each draft out by hand.

A working folder in Claude Cowork avoids both chores. She drags the files into one folder on her machine, for example `Webinars / apr-platform-overview`. The transcript and slides go in, and attendee questions and a brand-voice guide are optional additions. She then gives Claude access to that folder in the Claude desktop app.

Claude reads the files where they sit and writes each draft back to the same folder as its own file, alongside the sources. Amara reviews the drafts locally and publishes them from wherever she normally does.